A contractor's estimating app has a Claude agent pricing a kitchen renovation. Ten minutes in, the homeowner sends a revised floor plan, and the app's workaround is to throw the conversation away and start over with both documents.

Claude Managed Agents can take another file while the work is under way. A session (one running conversation with an agent) accepts extra resources after it has been opened. In the Anthropic Go SDK, upload the plan first, then pass the uploaded file's ID to `client.Beta.Sessions.Resources.Add` together with the ID of the open session:

```go
file, err := client.Beta.Files.Upload(ctx, anthropic.BetaFileUploadParams{
    File: planFile, // from os.Open
})
if err != nil {
    panic(err)
}

resource, err := client.Beta.Sessions.Resources.Add(ctx, session.ID, anthropic.BetaSessionResourceAddParams{
    BetaManagedAgentsFileResourceParams: anthropic.BetaManagedAgentsFileResourceParams{
        FileID: file.ID,
    },
})
if err != nil {
    panic(err)
}
fmt.Println(resource.ID)
```

`FileID` is not set directly on `BetaSessionResourceAddParams`; it sits inside the nested `BetaManagedAgentsFileResourceParams` struct. Both calls live in the SDK's `Beta` namespace.